A bakery owner who drafts supplier emails on claude.ai notices entries tied to social networks among the data that the site stores in his browser. He wonders what they do and whether the service depends on them.

Entries listed for targeted marketing, such as Facebook's `_fbp`, are marketing cookies, and they are not necessary to deliver Anthropic's Services. They help Anthropic market the Services more effectively to users whom Anthropic, its service providers and its business partners believe may be interested. They also help provide Anthropic with aggregated reporting and let it know when marketing content has been shown to a person.

He can control how and when his personal data is shared or used by clicking "Settings > Help > Your privacy choices" in the overflow menu of claude.ai or by enabling global privacy controls in his browser.